To archive a workspace on Claude Platform on AWS, there are three places to go, and the same three serve for creating or updating one. The Admin API does it through `POST /v1/organizations/workspaces/{id}/archive` under the `ArchiveWorkspace` IAM action. The AWS Console is a second place. The third is the Claude Console, where these workspace changes require the Admin role. For registering and attaching an encryption key without API calls, the interface to use is the Claude Console.